# Worked example: unlinking two customers approved under different scopes

An app on the Claude Platform OAuth beta bills customers' Claude organizations for the Claude API requests that they direct it to make. Customer A approved `billing:attribution`, the current scope, which is sent by itself or with `offline_access`. Customer B linked earlier through `org:billing_attribution`, now deprecated in its favor. The app wants to unlink both.

**Customer A.** The app posts A's access token as `token` to `https://auth.claude.com/v1/oauth/revoke`, along with its client authentication parameters. Revoking any one token of a `billing:attribution` connection ends the connection and all of its tokens. The HTTP 200 reply lists the ID: `{"revoked_connection_ids": ["ocon_01HV9Z"]}`.

**Customer B, first try.** The same request with B's access token ends that token alone. The reply is still 200, but the list is empty, because a token ended and no connection did. An unknown or other-app token or ID, or an already ended connection, would yield an identical reply.

**Customer B, second try.** The app sends B's `ocon_` ID instead:

```bash
curl https://auth.claude.com/v1/oauth/revoke \
  -H "Content-Type: application/x-www-form-urlencoded" \
  --data-urlencode "connection_id=$CONNECTION_ID" \
  --data-urlencode "client_id=$CLIENT_ID" \
  --data-urlencode "client_assertion_type=urn:ietf:params:oauth:client-assertion-type:jwt-bearer" \
  --data-urlencode "client_assertion=$CLIENT_ASSERTION"
```

Using `user_profile_id` with a `uprof_` ID would also work, ending all of the app's connections on that profile. A request takes exactly one of the three targets, and `token_type_hint` is ignored. Any other access token from B's deprecated-scope connection might keep working until it expires.

**Other ways A's tokens could have been revoked.** The customer or the app unlinking, or the tokens' workspace being archived, would do it. So would A approving different scopes on the same user profile and the app exchanging that code, which replaces the connection.